The Dext connector for Claude lists ten tools for tax and ledger data on its marketplace page: `get_ct_estimate`, `get_vat_return`, `get_xero_bank_balances`, `invoice_lookup`, `list_invoices`, `list_aged_payables`, `list_aged_receivables`, `list_assets`, `list_journals` and `list_wages_journals`. CT in the first name stands for Corporation Tax. The connector is meant for accounting and bookkeeping firms, and its listing says all of its tools are read-only.